Before switching on a new university client, a developer at a tutoring platform wants proof that the pipeline works. Her usual smoke test is a folder of deliberately nasty prompts that she fires at any new environment.

That folder is the wrong tool for verifying Enterprise Frontier Safeguards (EFS) on Claude Platform. When the platform holds the storage bucket, it verifies by sending test requests through the workspace with EFS on, with the customer's user profile ID in the `anthropic-user-profile-id` header. Anthropic attributes those requests to that customer, here the university, so the content must be harmless.

A plain prompt such as a request to explain fractions does the job. She then looks for new objects under `slab/` or `safeguards-data/slab/` in the platform's bucket.